**Adjusting thinking depth after leaving Claude Opus 5**

A Claude API request that specifies no effort runs at `high` on Claude Opus 5 but at `medium` on Claude Opus 5.5, Claude Opus 5.6 and Claude Sonnet 5.6. A developer who switches to one of those three and wants to keep the `high` level has to ask for it. Their thinking depth is set through `output_config.effort`, shown here as a TypeScript request property:

```typescript
output_config: { effort: "high" },
```